Standard cost cannot be obtained from Infor M3 by the Claude for Manufacturing plugin, so a plant on M3 has it placed on the gaps list. For a purchase-based figure, the plugin reads last purchase price out of purchase order lines. Both points are written into the plant profile on one entry, the Cost fields line of the M3 form of the `### ERP scope` section.